The absence of `purview_sensitivity_labels` from a Compliance API response, or a `null` in its place, means that Anthropic recorded no answer about that file's Microsoft Purview sensitivity labels. The file itself can still have a label. Causes include an organization that doesn't get labels, an upload made before labels were on, and some ways of adding a file. The field is part of a beta for Claude Enterprise organizations.